**Q: Which value controls whether setup runs during an Argo CD sync of a Claude Enterprise MCP tunnel, and do I leave it changed?**

A: The value is `setup.skip`. To run setup again, set it like this:

```yaml
setup.skip: false
```

Then start a full sync. If the previous sync failed, start the new one the way the fix for an Argo CD sync failing at setup describes.

Whether you change it back depends on your certificates. With your own certificate authority (CA), set `setup.skip` back to `true` afterward; that last step applies only to that case.

Keep the `mcp-tunnel` Secret throughout, because it can hold a CA already on the tunnel. Setup doesn't run if your certificate option is your own server certificate.